**Quick diff, please: how do rows for the new projects experience differ from classic project rows in the Claude Enterprise Analytics API?**

The new projects experience is reported by `/v1/organizations/analytics/projects`, and classic projects by `/v1/organizations/analytics/apps/chat/projects`. The rows differ like this:

| | Classic | New projects experience |
| --- | --- | --- |
| `project_id` prefix | `claude_proj_` | `chan_` |
| Count field | `distinct_conversation_count` | `distinct_session_count` |

Rows on the new endpoint also carry `project_status`, which is `active` or `archived`, and `null` for a deleted project. On that endpoint, `project_name` is `null` in three cases: the project is private, it was deleted, or it has no name. A missing name therefore does not prove deletion, so read `project_status` for that.